Claude Managed Agents applies five familiar pricing rules to its sessions:

- Tokens cost the standard rates of the model in use.
- Prompt caching multipliers work identically, and the cache read price differs by model.
- Web search costs $10 USD per 1,000 searches.
- Fast mode premium pricing applies when `model.speed` is `"fast"`.
- The 1.1x data residency multiplier applies when `model.inference_geo` is `"us"`.

The Batch API discount is left out, because sessions are stateful and interactive.